**Q: I run a small shop and don't want to build anything. Am I right that Triple Whale has ready-made agents I could just put on a schedule?**

A: Yes, that is what Triple Whale's Agent Library is for. As Anthropic's case study describes it, the library is a set of pre-built agents covering acquisition, retention, website conversion and business operations. They are also customizable, and brands can schedule them to run at different cadences, which provides fresh insights without manual effort. The case study presents scheduling as a change in how teams operate: rather than reactively investigating issues, brands receive proactive morning briefings with new insights from across their business. The library is part of an agent system that Triple Whale built with Claude at its core.